For a teacher it labels OSE-confirmed, meaning one who already has the OpenSciEd (OSE) curriculum, Anthropic's `k12-lesson-plan-creation` skill tells Claude to write a distinct lesson that complements the curriculum and does not replicate or lightly adapt any OpenSciEd lesson. Claude consults the OpenSciEd materials in the Learning Commons Knowledge Graph to understand which phenomenon, practices and routines OpenSciEd uses for the standard. It then designs an original investigation and discussion sequence that covers the same three-dimensional learning differently.